**Mixing a non-Claude model into a Claude conversation**

A conversation can include a turn from another provider's model without invalidating reasoning that Claude already produced. This matters with preserved thinking on models like Claude Fable 5.2 or Claude Haiku 5.5, where changing earlier messages makes thinking blocks fail the prefix check and conversations should only be added to. Append the outside model's turn after the existing messages, and express it as `text` and `tool_use` content.